**`ClaudeSDKClient` in the Python Claude Agent SDK**

`ClaudeSDKClient` handles session IDs internally. Every call to `client.query()` on the same client instance automatically continues the same session (the accumulated conversation history), so a later query has full context from earlier ones without an explicit `resume` or session ID. To read the output, call `client.receive_response()`, which iterates over the messages for the current query.

```python
async with ClaudeSDKClient(options=options) as client:
    await client.query("Analyze the auth module")
    async for message in client.receive_response():
        print(message)

    await client.query("Now refactor it to use JWT")  # same session
    async for message in client.receive_response():
        print(message)
```